Generated output improves when a model can incorporate more of the information that a retrieval step has found. In retrieval augmented generation (RAG), where Claude answers using material drawn from a knowledge base, the property that permits this is a larger context window. The July 2, 2024 Claude Cookbook guide on RAG included the point among its evaluation questions, and in the recorded run Claude 3.5 Sonnet, the judge, accepted Claude 3 Haiku's answer on it.